Finding a Plugin's newest version in the Claude Plugins API takes no paging. Call `GET /v1/organizations/plugins/{plugin_id}/versions`, the List Plugin Versions endpoint, and read the opening entry of the `data` array on page one. That entry is the same version the Plugin points to through its `latest_version_id`. The call works for Claude Enterprise organizations; those with HIPAA readiness enabled cannot use it, and neither can Claude Platform (Claude Console) organizations.